**Case study: a pet-supply retailer upgrades an assistant it won't replace**

The retailer in this scenario has run its own shopping assistant for some time and has no wish to start over. Its engineers turn to Claude for commerce, Anthropic's open-source blueprint for commerce agents, and to the Claude Code plugin that ships with it.

Their first move is `/review-commerce-agent`, the command meant for an agent already in operation. It produces a map of the existing assistant and a comparison against the reference implementation. Conversion follows the team's selection, so the engineers pick the parts they want brought into line, and the command converts those.

While they weigh the comparison, the conversation drifts to showing products as interface components. The plugin has a skill on UI as tools, and its skills load when a Claude Code conversation matches them. The other five cover the architecture, prompt caching, trust and safety, evals, and merchant operations.

Next, the support lead asks for help with delivery and return questions. The team runs `/add-commerce-flow`, which adds one flow to an existing agent. The flow arrives with three things done: its skill copied over, the tools it calls wired in, and its first eval cases written. A second flow would mean running the command again.

One engineer prefers to write some backend code personally and consults the backend guide in the repository. It walks through identity and credentials, ordered flows, checkout hand-off, and products with options, and the last topic suits a catalog where one dog food comes in several bag sizes.